# Worked example: a managed MCP server that signs in with Google

An administrator is adding a remote managed MCP server to Claude Desktop through the Enterprise Admin Console. Users will sign in with Google, and in this example sign-in is refused without a client secret. That refusal is the only reason to add a secret at all.

**Creating the client.** The administrator creates a Google OAuth client of the **Desktop app** type. The type can't be judged from the secret, since a **Web application** client's secret starts with the same `GOCSPX-` prefix. The difference is confidentiality: Google doesn't treat a Desktop-app secret as confidential, which is why the console accepts it, while a Web application secret is confidential. The client to create is always a Desktop app.

**Filling in the entry.** With **OAuth** set to **Bring your own client**, the fields read:

| Field | Value |
| - | - |
| **Client ID** | The ID of the Desktop app client |
| **Client secret** | The secret, beginning `GOCSPX-` |
| **Authorization server** | `["https://accounts.google.com"]` |
| **Tenant ID** | Empty |

The console stores the secret only when the last three rows hold, with the issuer written exactly as shown and no trailing slash. It stores a **Client secret** for no other kind of client.

**Authorization server** is mandatory once a secret or a secret helper script is set. Claude Desktop sends the secret solely to the token endpoint of the issuer named there, so a misconfigured or compromised MCP server can't steer the token exchange, or the secret, elsewhere.

**Testing.** The console has no connection test for MCP servers. Before announcing the server, the administrator signs in to Claude Desktop as an organization member and signs in to the server. An OAuth setting that doesn't match the server makes that sign-in fail.